**Q: Our first AI agent works and people rely on it. What comes next?**

The next step, according to Anthropic's November 2025 article "Building AI agents for startups", is to build something bigger: shared systems that work across multiple functions of the business. The article sets a condition for this move, which is that agents are already handling real work and the team trusts them. From there, it says, those shared systems can eventually take on the complex, high-stakes processes that drive business outcomes. The order matters in Anthropic's account: initial wins and trust come first, cross-functional systems follow, and the high-stakes processes come later still.